The maintainer of a company design system is puzzled by old records that list readers he never invited. He has been messaging them one at a time to ask how they got in.

The records may already answer that. In the Compliance API activity `design_project_viewed`, the optional `access_via` field records how the viewer was authorized to open a Claude Design project:

- "owner": the project's owner.
- "member_grant": an individually invited member.
- "org_link": org-wide link sharing.
- "trusted_service": an authorized agent.
- "design_system_reference": an indirect read of a design system through a project that uses it.

For uninvited colleagues, "org_link" and "design_system_reference" are the values to look for. The field can be missing or null. This activity type is retired and content reads are no longer recorded, so `GET /v1/compliance/activities` shows it only for reads made while it was active.